# A conversation about moving a laptop task into CI

**Priya:** I list pending invites through the Claude Admin API from my laptop every week. I run `ant profile list` to see which profile has the `*`, so I can switch back later, then this:

```bash
ant auth login --profile admin --scope "org:admin" --base-url https://api.anthropic.com
```

**Tomas:** Why the separate `admin` profile?

**Priya:** It keeps my routine `ant` commands from running with elevated access. Can I put the same login in our CI job?

**Tomas:** No. Interactive login is for people. Automation uses workload identity federation, where the job presents a JWT and gets an access token back. You need a service account with `organization_role` set to `admin`, and a federation rule aimed at it with `oauth_scope: org:admin`.

**Priya:** I'll script the rule.

**Tomas:** That one rule has to be made by a human in the Claude Console. After that, the job only needs environment variables:

```bash
export ANTHROPIC_FEDERATION_RULE_ID=fdrl_...
export ANTHROPIC_ORGANIZATION_ID=<org-uuid>
export ANTHROPIC_IDENTITY_TOKEN_FILE=/path/to/jwt
ant beta:organization:invites list
```

You can add `ANTHROPIC_SERVICE_ACCOUNT_ID=svac_...` for the rule's target, though it's optional. `ANTHROPIC_IDENTITY_TOKEN` works in place of the file path.

**Priya:** Who swaps the JWT for a token?

**Tomas:** The CLI does, and so does an SDK client constructed with no arguments. Both refresh before expiry. By default a JWT with a `jti` claim is accepted only once, so write a fresh one before each new process and each refresh.

**Priya:** My old notes have a raw curl version of the call.

**Tomas:** If you ever run that, send `anthropic-version` on every request, for example `anthropic-version: 2026-10-21`.